**Can someone walk me through what the DNS-auth GitHub Actions workflow for the MCP Registry does, in order? I also assumed it needed `id-token: write`.**

It doesn't: the DNS example in `.github/workflows/publish-mcp.yml` grants only `contents: read`. It fires when a tag matching `v*` is pushed and pins the publisher CLI to one release:

```yaml
on:
  push:
    tags: ["v*"]

jobs:
  publish:
    runs-on: ubuntu-latest
    permissions:
      contents: read
    env:
      MCP_PUBLISHER_VERSION: v1.8.1
```

The steps publish the npm package first. Next they install cosign, download the `mcp-publisher` archive and check it against its Sigstore bundle with `cosign verify-blob` before unpacking it. Only then does the job run `./mcp-publisher login dns` and `./mcp-publisher publish`. When upgrading, change `MCP_PUBLISHER_VERSION` deliberately rather than using the mutable `releases/latest` URL. The registry is currently in preview.